**Q: First week with Claude Managed Agents. Where do the search and fetch options go? I can't tell whether they sit on the toolset or on each tool.**

They go on each tool, as entries in the `configs` array of `agent_toolset_20260401`. Toolset-wide defaults, such as the permission policy, belong in `default_config`.

```json
{
  "type": "agent_toolset_20260401",
  "default_config": { "permission_policy": { "type": "auto" } },
  "configs": [
    {
      "type": "web_search",
      "name": "web_search",
      "enabled": true,
      "allowed_domains": ["docs.example.com", "arxiv.org"],
      "user_location": { "type": "approximate", "country": "US", "timezone": "America/Los_Angeles" }
    },
    {
      "type": "web_fetch",
      "name": "web_fetch",
      "enabled": true,
      "blocked_domains": ["ads.example.com"],
      "max_content_tokens": 50000
    }
  ]
}
```

Here search is confined to two hosts and given an approximate location, while fetch avoids one host and caps fetched text at 50000 tokens. `user_location` applies to `web_search`, and `max_content_tokens` applies to `web_fetch`. Either tool takes `allowed_domains` or `blocked_domains`, never both on one entry.